Picture a thread writing the last paragraph of a report in a budgeted Claude Managed Agents session. That one request completes the turn and also pushes consumed list cost across the cap. The thread's idle event, `session.thread_status_idle`, then shows `end_turn`, as an ordinary completion would, while the session is in fact paused at its budget. Code that trusted the thread would overlook the pause. The value that stays correct is the session-level `stop_reason`, which reports `budget_reached`.